`content`, `output`, `diff`, `file_path` and `bash_command` are the attributes of the `tool.output` span event in Claude Code's OpenTelemetry traces (beta), which needs `OTEL_LOG_TOOL_CONTENT=1`. `content` is the text Read returned or the text Write was asked to write. `output` is Bash's combined output, with stderr interleaved into stdout; for MCP tools, WebFetch and WebSearch it is the text blocks joined by newlines, with an image or document replaced by a placeholder such as `[image]`. `diff` (Edit's structured patch), `file_path`, `bash_command` and Write's `content` also require `OTEL_LOG_TOOL_DETAILS`.